Gabriel, a contractor setting up GitHub Actions for a travel-booking client, needs a job that replays past coding tasks against the team's agent. He has three questions: how to reach old commits, how to get the tool onto the runner, and how to supply credentials.

The job runs Claude Code evals, which are task prompts with checks that define an acceptable result. The example workflow in Claude Academy's AI-native SDLC playbook answers all three questions:

```yaml
steps:
  - uses: actions/checkout@v4
    with:
      fetch-depth: 0   # each eval starts from an older commit
  - run: npm install -g @anthropic-ai/claude-code
  - name: Run eval suite
    env:
      ANTHROPIC_API_KEY: ${{ secrets.ANTHROPIC_API_KEY }}
```

The checkout uses `fetch-depth: 0` because each eval starts from an older commit. The `npm` line installs Claude Code, and the `env` block passes the API key from a secret; that key needs budget for eval runs. The step's `run` script, omitted here, loops over the evals.